**`scripts/check.py` and the lint gate of claude-for-msft-365-install**

`check.py` is the first of two commands in the lint gate that the `verify` skill defines for Anthropic's claude-for-msft-365-install plugin. It lints every manifest, and it self-installs the pre-commit hook that patch-bumps `.claude-plugin/plugin.json`. It must be run from the root of the anthropics/financial-services repository rather than from the plugin directory, and the skill says to run it before committing. The second command applies `bash -n` to a shell script.

```bash
python3 scripts/check.py           # from the REPO ROOT, not the plugin dir
bash -n claude-for-msft-365-install/scripts/<script>.sh
```